Step 1 of the `custom-connector` skill in Claude for Manufacturing is to identify the system precisely. Claude establishes the vendor, the product, the version, the deployment model, and who administers the system inside the customer's organization. The skill explains the need for this detail with an example: "We use SAP" is not enough, because S/4HANA cloud and ECC on-prem are different problems that fall on different tiers of the skill's access ladder.